The agent behind a concert ticketing help desk is defined and already knows the address of the order-lookup tool server. That server wants a login, though, and the developer needs a way to supply one when a run starts.

Claude Managed Agents (beta) supplies credentials for an MCP server, an external tool server the agent declares by URL, at session creation. A vault holds the credentials for that server URL, and the session, one run of the agent, names the vault in the `vault_ids` array of `POST /v1/sessions`.

```bash
curl -X POST https://api.anthropic.com/v1/sessions \
  -H "Content-Type: application/json" \
  -H "x-api-key: $ANTHROPIC_API_KEY" \
  -H "anthropic-version: 2026-10-21" \
  -H "anthropic-beta: managed-agents-2026-04-01" \
  -d '{
    "agent": "agent_abc123",
    "environment_id": "env_abc123",
    "async_tools": { "type": "enabled" },
    "vault_ids": ["vlt_abc123"]
  }'
```

Here `vlt_abc123` stands for the ID of the vault the developer created.